The `dpa-review` skill, which Anthropic includes in the privacy-legal plugin of its claude-for-legal repository, has Claude watch for a vendor's right to use data for "service improvement" in a Data Processing Agreement. The skill describes the gap as "Potential training on our data", written from the side of the controller. Claude's instruction is to strike the clause and to limit processing to providing the service to the controller, that is, the user's company.